# Feature Clients in the Zoom Video SDK for Web

The Zoom plugin in Anthropic's `anthropics/knowledge-work-plugins` repository includes a reference for the Zoom Video SDK for Web, a library for building custom video applications in the browser on Zoom's infrastructure. An app creates one session object with `ZoomVideo.createClient()`. Several features are then reached through smaller, specialised clients that this main client hands out.

**Recording.** `client.getRecordingClient()` returns the object that controls cloud recording. Starting and stopping are restricted to the host, the participant with role=1. Status updates arrive on the main client through the `recording-change` event, whose payload carries `status`.

**Transcription.** `client.getLiveTranscriptionClient()` switches live transcription on and off. Captions are delivered on the main client as `caption-message` events, each with a `displayName` and a `text`.

**Files.** File transfer belongs to the chat client. The second argument of `sendFile` is the receiver: `0` addresses everyone, and a user ID addresses one person.

**Subsessions.** In place of native breakout rooms, the Video SDK has "Subsessions", managed through `client.getSubsessionClient()`.

```javascript
const recordingClient = client.getRecordingClient();
await recordingClient.startCloudRecording();
await recordingClient.stopCloudRecording();

const transcriptionClient = client.getLiveTranscriptionClient();
await transcriptionClient.startLiveTranscription();
await transcriptionClient.stopLiveTranscription();

const chatClient = client.getChatClient();
await chatClient.sendFile(file, 0);
await chatClient.sendFile(file, userId);

const subsessionClient = client.getSubsessionClient();
const roomNames = ['Room 1', 'Room 2', 'Room 3'];
await subsessionClient.createSubsessions(roomNames);
const rooms = subsessionClient.getSubsessionList();
await subsessionClient.openSubsessions(rooms);
await subsessionClient.broadcast('Please return to main session in 5 minutes');
await subsessionClient.closeAllSubsessions();
```

The subsession calls take different inputs at each stage. Creation accepts an array of names, while opening accepts the list that `getSubsessionList()` returns. A single `broadcast` call delivers its text to all rooms, and `closeAllSubsessions()` closes every one of them.